A developer building a trip-packing assistant in Go writes each tool's input description twice: once as a struct for the code and once as a hand-built JSON schema for Claude. The two copies keep drifting apart. The tool runner in the Claude API's Go SDK (`BetaToolRunner`, in beta, via the `toolrunner` package) removes the second copy, because it generates the input schema automatically from the struct's `jsonschema` tags.

```go
type GetWeatherInput struct {
    City string `json:"city" jsonschema:"required,description=The city name"`
}

weatherTool, err := toolrunner.NewBetaToolFromJSONSchema(
    "get_weather",
    "Get current weather for a city",
    func(ctx context.Context, input GetWeatherInput) (anthropic.BetaToolResultBlockParamContentUnion, error) {
        return anthropic.BetaToolResultBlockParamContentUnion{
            OfText: &anthropic.BetaTextBlockParam{Text: "Sunny in " + input.City},
        }, nil
    },
)
```

Here the tag marks `city` as required and describes it. The handler function receives the same struct as its typed input, so the packing assistant keeps one definition per tool.